**Computing how many more people we can invite**

*Our Claude Enterprise plan has a fixed number of purchased seats. Is "seats minus members" the right headroom figure before calling the Admin API?*

Subtract pending invites too. On a plan that draws members from a finite pool of purchased seats, an invite consumes a seat as soon as it is pending, before anyone accepts. When no seat is free, creating an invite fails with a 400 error rather than purchasing a seat.

Three events return a seat to the pool: the invite is withdrawn, the invite expires, or the member is removed later. Withdrawal is possible only while the invite's status is `pending`.